The `status` field of an Anthropic Compliance API `org_security_control_attestation_updated` activity must not be mapped to `status_id`, or to any pass or fail value, in the Open Cybersecurity Schema Framework (OCSF) 1.6.0. An attestation is a person's statement about a security control, not the result of a check. The mapping copies `status` unchanged to `entity.data.status`.